**When the old certificate files can go**

Ingrid likes a tidy server. She has just restarted her team's Claude Code proxy with new certificate files, the service came up, and she is ready to wipe the previous set.

With Claude Code's self-hosted Agent Proxy, it is too early for that. Replacing either certificate authority (CA), serving or interception, requires keeping a way back. Ingrid holds on to the old files until a session works through the proxy. On a VM where she copied the new files with `cp -a --backup=simple --suffix=-old`, the old ones sit in `/etc/agent-proxy` with `-old` added to their names.

Once a session has worked through the proxy, two cleanups follow. Ingrid deletes the old files, and she removes the old CA from the runners, which trusted both CAs during the change.